**Q: Our production code wraps the Claude API call in a bunch of app logic. For the eval script, wouldn't it be cleaner to write a fresh, minimal Claude call with the same prompt?**

It would look cleaner and measure the wrong thing. The runner, meaning the part of the eval that executes your app against each test input, must call the application's actual entry point. A Claude call rebuilt from scratch inside the eval script is a second implementation, and it diverges from what production does without any warning. Your scores would then describe the copy, while the deploy decision you're making concerns the real app. Have the runner invoke the same entry point that production uses, and grade whatever comes out of it.